**Installing a validator for skill frontmatter**

Checking that a custom Claude skill's `SKILL.md` frontmatter conforms to the Agent Skills specification takes a tool you install yourself, because it isn't preinstalled. Start by cloning the GitHub repository `agentskills/agentskills`. Then follow the README to install the tool into a Python virtual environment. While that environment is active, the command is on your `PATH` and can be run from the terminal. The tool is the reference validator named `skills-ref`, found in the repository's `skills-ref` folder.